**Once my bot is inside a Zoom meeting via the Windows Meeting SDK, how do I connect it to audio and mute itself?**

The `SetupControllers()` example in the Zoom plugin's Windows Meeting SDK guide does both. It asks the meeting service (`g_meetingService`, an `IMeetingService*`) for the `IMeetingAudioController`, confirms the pointer is not null, calls `JoinVoip()`, and then mutes itself with `MuteAudio(0, true)`.

```cpp
IMeetingAudioController* audioCtrl = g_meetingService->GetMeetingAudioController();
if (audioCtrl) {
    audioCtrl->JoinVoip();
    audioCtrl->MuteAudio(0, true);  // Mute self
}
```

The guide warns that this function must be called only after the meeting status reaches `MEETING_STATUS_INMEETING`.